Something is missing from the traces of a wedding-seating planner. The Go backend uses the Anthropic SDK and has a tracer provider registered, yet the part of each request handled by the Claude API never attaches to the trace.

One cause is an absent propagator, the OpenTelemetry component that passes trace context along in request headers. OpenTelemetry for Go registers none by default. Without one, the Anthropic Go SDK sends no `traceparent` header, and Claude API spans cannot join the trace. Registering a tracer provider does not take care of this, because the propagator has its own registration call:

```go
otel.SetTracerProvider(provider)
otel.SetTextMapPropagator(propagation.TraceContext{})

client := anthropic.NewClient()
```

The second line is the fix. `otel.SetTextMapPropagator` comes from `go.opentelemetry.io/otel`, and `propagation.TraceContext` comes from `go.opentelemetry.io/otel/propagation`. In the planner, both registrations go in the startup code ahead of the seating requests.